**After years of process rollouts, I want to know how a team tries the new way of working in practice. What does "From Claude Code to an AI-native SDLC" cover on that?**

Anthropic's on-demand webinar "From Claude Code to an AI-native SDLC" teaches how to run one real feature through the new AI-native process in a hands-on workshop. The unit of work in that workshop is a single feature, and it is a real one. SDLC in the title is the software development lifecycle. The webinar's other topics are rating each lifecycle stage separately, mapping one change from idea to production to find the real bottleneck, and taking a baseline that pairs speed measures with quality measures.